# Outside data and asynchronous code in the Anthropic SDK for Rust

Anthropic keeps the code-review instructions for its Rust SDK in REVIEW.md, in the anthropic-sdk-rust repository on GitHub. Most of that file is the output of a generator, which is where any change to those parts belongs. The exception is headed "This repository's own rules" and covers the review of hand-written code. Like the rest of the file, it separates what a reviewer reports as "Important", alongside functional bugs, from what a reviewer leaves alone.

## Data from outside the program

Four origins are named: the API, the network, a file and the environment. Applying `unwrap`, `expect`, indexing or `panic!` to what any of them gives is an Important finding. JSON has a rule of its own. When JSON from outside the program is read with `serde_json::from_*` into a `Value` or into a caller's type, and `crate::wire` has the reader, the reviewer reports it.

One form of access is treated differently. Reading a `serde_json::Value` by key is not reported, since it gives `null` and does not panic. A `_` match arm is likewise accepted when it passes over kinds of block or event that the code has no use for.

## Futures, locks and time

In asynchronous code, a future or stream that is not `Send` is Important, and so is a lock held across an `.await`. The rule on time is conditional: blocking work, `std::time::Instant` or `tokio::time` is reported where the client's timer or `crate::time` would serve. Calling `clone` on a `Client` or on a resource handle appears on the list of things not to report.